**Decisions to make before linking for user profiles**

Two decisions come ahead of connecting a cloud account, such as an AWS account used for Amazon Bedrock, to an Anthropic organization for Claude user profiles. The first is which organization to use, and it deserves care because undoing a link on an account or project isn't something you can do on your own. The second applies to businesses that offer their end customers zero data retention (ZDR): they work out traffic separation with their Anthropic account team while nothing is linked yet.